**Setting up a group for a short project and tearing it down afterwards**

A Claude Enterprise administrator can script the whole life of a project group: create it, fill it with people, give it a new name midway, drop those who roll off, and delete it at the end. All of these Admin API writes call for a key with the `write:rbac_groups` scope. The plan does not carry over to a group that came from the identity provider. Such a group is marked `source_type: "scim"`, its name and member list belong to the provider, and the API is unable to change it.